**MCP features called deprecated before the lifecycle policy**

Before the Model Context Protocol (MCP) had a feature lifecycle policy, some items were already described as deprecated: the values `"thisServer"` and `"allServers"` of Sampling's `includeContext` field (deprecated in revision 2025-11-25) and the HTTP+SSE transport (deprecated in revision 2025-03-26). They now hold the policy's Deprecated state, and the mechanism that reclassifies them is the set of transition provisions in SEP-2596.